**`MCP_INSPECTOR_ALLOWED_HOSTS`: extra `Host` header values**

`MCP_INSPECTOR_ALLOWED_HOSTS` is a comma-separated list of extra hostnames that the MCP Inspector web backend accepts in the HTTP `Host` header. It exists for a reverse proxy that rewrites `Host`. Several hosts need no entry because they are always accepted: `localhost`, `*.localhost`, IPv4 literals, bracketed IPv6 literals, the bind host (unless it is a wildcard), and the hostname of every entry in the `ALLOWED_ORIGINS` allow-list. Any other `Host` receives a `403`.

```bash
MCP_INSPECTOR_ALLOWED_HOSTS=inspector.example.com mcp-inspector --web
```